Handling a queue of Zoom support sessions can rest on waiting room and host control automation. In the same design, agents join those sessions from a desktop app, and three modules (participants, chat and share) carry the assistance workflows. The Zoom plugin for Claude lists this arrangement among the scenarios in its Meeting SDK Electron skill under the name "support operations dashboard". The plugin's directory is `partner-built/zoom-plugin` in the GitHub repository `anthropics/knowledge-work-plugins`.